A history sidebar needs the past conversations of one project with the most recent at the top. The Python Claude Agent SDK delivers metadata in exactly that order through `list_sessions()`, which scans the project's transcript directory. The function needs `claude-agent-sdk` 0.1.51 or newer and takes the project path as `directory`:

```python
from claude_agent_sdk import list_sessions

for s in list_sessions(directory=DEMO_DIR):  # DEMO_DIR: project path
    print(s.session_id[:8], s.summary)
```